**Q: With Claude Code's `managedSourcesBehavior` set to `"merge"`, what happens when two admin sources both have allow rules, or disagree about a lock like bypass mode?**

Lists and locks follow different rules under `"merge"` (Claude Code v2.1.242 or later).

List keys, such as `permissions.allow` and `sandbox.network.allowedDomains`, combine entries from every source. Restriction allowlists such as `availableModels` are a separate kind and aren't combined this way.

Locks are Boolean or enum keys such as `allowManagedPermissionRulesOnly`, `permissions.disableBypassPermissionsMode`, `availableModelsMatch` and `crossSessionInbound`. Claude Code applies the strictest value that any source sets, so a lower source can tighten a lock. When no source sets a strict value, a looser value applies only if it comes from the highest source.